Ground-truth isolation is a grader-design requirement for evals that compare models, prompts or configurations on Claude Platform. It means that the model under test has no structural way to reach the ground truth, the expected answers used for scoring. The answers must not sit in a sandbox file, a checked-out repo, leftover commit history or a grader prompt that the model can see. If the model has search, they must not be on the open web either. An instruction such as "don't look" in the prompt does not count as a defence.